An engineer at a bicycle shop adds a new tool to the company's storefront MCP server and restarts it, yet the hosted shopping assistant cannot use it.

This is intended in the shopping agent from Anthropic's commerce-agents repository. In its Managed Agents manifest, `agent.yaml`, the MCP toolset is deny-by-default: a tool that the server adds is unusable until it is enabled in the manifest. The engineer has to enable it there.

While editing, it helps to know how permissions are divided. Reads run without confirmation. Writes pause the session under the `always_ask` policy until the app confirms them. The manifest is not the only control, either: the MCP server enforces provenance and caps whichever policy the manifest sets, so those checks still apply if someone changes the manifest's policy.